Outbound identity federation is the AWS account setting that lets AWS confirm to Anthropic that an account belongs to the company presenting it. A company that serves Claude to end customers through Amazon Bedrock and wants to become an Enterprise Frontier Safeguards (EFS) platform turns it on first, before starting the application itself. One AWS CLI command does it:

```bash
aws iam enable-outbound-web-identity-federation
```